`endpoint.url_validation` is the Zoom webhook event that carries a URL validation challenge. The Realtime Media Streams (RTMS) quickstart in the Zoom plugin for Claude answers it by computing an HMAC-SHA256 of `payload.plainToken`, keyed with the webhook secret token stored in `ZOOM_SECRET_TOKEN`, and encoding the digest as hex. The reply is JSON with two fields, `plainToken` and `encryptedToken`.

```javascript
if (event === 'endpoint.url_validation') {
  const hash = crypto
    .createHmac('sha256', process.env.ZOOM_SECRET_TOKEN)
    .update(payload.plainToken)
    .digest('hex');
  return res.json({ plainToken: payload.plainToken, encryptedToken: hash });
}
```